**Q: While post-processing a `pptxgenjs` deck I noticed `<p:notesMasterIdLst>` sits after `<p:sldIdLst>`. It looks odd, but my instinct is to leave it alone. Right call?**

Yes, leave it. Anthropic's `pptx` skill in the anthropics/skills repository says never to reorder the children of `<p:presentation>`. The `pptxgenjs` library writes `<p:notesMasterIdLst>` right after `<p:sldIdLst>`, and it points both masters at one theme part. PowerPoint reads that arrangement without trouble.

The danger lies in tidying it up. According to the skill, moving the element makes the same deck unopenable, so any script that touches the XML should keep those children in the order that the library wrote them.